**The `.claude/plugin-name.local.md` pattern**

The `.claude/plugin-name.local.md` pattern is a way for a Claude Code plugin to keep its settings in a markdown file with YAML frontmatter. According to the plugin-dev plugin-settings reference, it gives simple, human-readable configuration that applies per project, is version-control friendly because it is gitignored, and is easy to parse with standard bash tools. It holds both structured config in YAML and freeform content in markdown. The reference recommends it for any plugin that needs user-configurable behavior or state persistence.